InfoTrack, the Claude marketplace plugin for Australian legal, property and compliance searches, has three tools with the `asic_mcp__` prefix whose names refer to individuals rather than organisations:

```
asic_mcp__order_individual_lookup
asic_mcp__order_individual_extract
asic_mcp__fetch_individual_extract_order
```

The first two use the verb "order", one for a lookup and one for an extract, while the third uses "fetch" and refers to an extract order.